The stratified sample, Tier 2 of a case-set audit for a Claude API eval, consists of twenty to fifty cases drawn for a close read. When the cases have `tags[0]`, the draw is stratified across it. When they do not, cases are drawn uniformly at random. Per-case checks are then applied to each sampled case, for example whether its reference answer actually passes the grader.